Migrating older codebases, bringing new engineers up to speed, helping with operational incidents and letting product managers and designers take part in technical work are four common uses of agentic coding tools. Anthropic labels them legacy system modernization, faster onboarding, incident response assistance and broader technical participation. The list comes from "How to scale agentic coding across your engineering organization," where Anthropic cautions that it does not exhaust the possibilities and only marks places to begin.